**I'd like to give Claude an extra tool for just one turn. Can I put a `tool_addition` block in a system message that has `clear_at` set?**

That request fails with a 400 error. Turn-scoped system messages (`clear_at: "next_user_message"`, in beta on the Claude Messages API with the `mid-conversation-system-clear-at-2026-08-21` header) carry only text: `content` is either a string or one or more `text` blocks. The API rejects `tool_addition` and `tool_removal` blocks on them, and it rejects `output_config` as well.

A valid one looks like this:

```json
{
  "role": "system",
  "clear_at": "next_user_message",
  "content": "Request independent reads in one turn."
}
```

Send tool changes (also in beta) or `output_config` in their own `role: "system"` message that has no `clear_at` field.